**How to Start a Kahoot With the Kahoot! Plugin for Claude**

The Kahoot! plugin appears in the Claude marketplace with the tagline "Create kahoots instantly". Its listing claims that a topic, a document or a link can become a live, interactive learning session within seconds. The steps below follow what the listing describes.

**1. Add the plugin.** The listing page has an "Add to Claude" link, which opens in a new tab.

**2. Provide the material.** The listing names three options: uploading a PDF, pasting meeting notes, or describing an idea.

**3. Ask for a kahoot.** Five onboarding prompts, meaning suggested first requests, are offered on the listing:

- "Turn my study notes into a kahoot I can practice with"
- "Make a 10-question game from this article"
- "Create a quick knowledge check for my team"
- "Build an onboarding kahoot for new employees"
- "Create an icebreaker game for a team meeting"

The first two prompts refer to existing material, namely study notes and an article. The last three state a purpose instead.

**4. Receive the activity.** According to the listing, AI generates the result automatically. It takes the form of a ready-to-play multiple-choice activity that is tailored to the needs of the person asking.

**The tools involved.** The plugin provides five tools, named as follows:

```
create_or_update_kahoot
get_kahoot
get_kahoot_editor_url
get_workspaces
preview_kahoot
```

Three of the five names begin with `get_`, and `get_workspaces` is the only one without the word "kahoot" in it.